# FAQ: the status and home of the MCP Events extension

**What is SEP-3415?**
It is an Extensions Track proposal for the Model Context Protocol (MCP), titled "Events Extension" and created on 2026-10-05. It defines Events, through which an MCP client subscribes to upstream happenings such as a PagerDuty incident, a Slack message or a GitHub push, so that an agent can react while the user is away.

**The status is Final. Does that make it the text to implement against?**
Not on its own. Having reached Final, SEP-3415 is kept as a historical record of the design as it was accepted. Protocol changes made after finalization do not appear in it. For authoritative requirements, consult the current MCP specification and its changelog.

**Where is the extension's specification published?**
According to SEP-3415, it is in the official extension repository `ext-events`, under `specification/beta/events/`. A second repository, `experimental-ext-triggers-events`, is where the extension is incubated.

**Who owns the extension?**
The Tasks and Events Working Group owns it. That group was formerly called the Triggers & Events Working Group, and its leads serve as the Extension Maintainers.

**What is the extension's identifier?**
The identifier is `io.modelcontextprotocol/events`.

**Does Events work with any protocol revision?**
No. It is defined for revision `2026-07-28` and later. The extension relies on three features that earlier revisions do not have: per-request client capabilities, `server/discover` and `subscriptions/listen`.